"What was my cap before it got bumped?" a data analyst asks Devon, the IT administrator at a logistics firm on Claude Enterprise. The analyst's increase request was approved automatically, and neither of them remembers the old figure.

Devon manages caps through the `anthropic_beta_spend_limit` resource of the Anthropic Terraform provider (public beta). While an automatic raise is in place, `auto_raise.reverts_to` describes what undoing it will do. When the revert restores an earlier figure, the variant `auto_raise.reverts_to.amount` holds a read-only String attribute, also called `amount`. It is the per-user limit the member had before the raise.

The value needs converting before Devon replies. It is a non-negative integer decimal string in the minor unit of the limit's `currency`, the ISO 4217 code of the organization's billing currency. For USD the unit is cents, so "50000" would mean $500.00.